Sofia, who manages a chain of bakeries, is helping a contractor write the background file for her new reporting agent. Her first draft pastes in every store's monthly sales, and the contractor asks whether all those rows belong there.

For a Claude Agent SDK agent, that file is `CLAUDE.md`, and the Claude Cookbook tutorial "The chief of staff agent" (September 12, 2025) compares it to an "onboarding document" that orients the agent. Detailed files are "source systems" that the agent queries when precision matters. The tutorial recommends four kinds of content for `CLAUDE.md`:

- high-level context and strategy
- company information and standards
- pointers to where detailed data lives
- guidelines on when to use high-level versus detailed numbers

Sofia moves the sales rows into CSV files. In `CLAUDE.md` she describes the business, names those files, and says when rounded totals are enough.